Daniel, a release engineer, has a helper script that calls the `claude` command. He is signed in to the Claude app, so he expects the script to work when it is launched from a session there. Instead the command stops with:

```
Programs started in a Claude app session can't use the app's sign-in
```

The message states the limit: being signed in to the app does not cover a program started inside one of its sessions. Claude Code's fix is to open a terminal and run:

```bash
claude auth login
```

The location matters. Daniel has to run `claude auth login` on the machine where the `claude` command ran. If his script executed on a build server, he signs in from a terminal on that server, not on his laptop.